A quote checked against its document at recording time stands behind every claim in an answer, according to the README of one Claude for Healthcare skill. The pipeline that produces those quotes works in stages: tool-less extraction passes go through every contract in parallel, reader agents pick up what the passes could not finish, cited findings land in a SQLite database on the local machine, and the final answer is written from that database's findings. Anthropic's name for this skill is Contract Reasoning.